**Decision guide: laying out buckets for Enterprise Frontier Safeguards**

Enterprise Frontier Safeguards (EFS, in beta) writes Sealed Safety Data, Anthropic's encrypted form of prompts, responses and model reasoning, to a bucket in your own cloud account. Four questions settle the bucket layout.

**Where do you use Claude?** That decides the provider.

| Where Claude is used | Bucket provider |
| --- | --- |
| Claude Platform | Amazon S3 or Google Cloud Storage |
| Claude Platform on AWS | Amazon S3 |
| Claude Models on Google Cloud (Anthropic managed) | Google Cloud Storage |

**Do you have several Anthropic organizations?** They can share a single AWS account, but they cannot share a bucket. Give every organization a bucket of its own with its own KMS key. Using a bucket ties it to one organization.

**Do you want a bucket per workspace?** Claude Platform and Claude Platform on AWS allow it, and you select each workspace's bucket in the Claude Console. If the buckets would be in Google Cloud Storage, speak with your Anthropic account team before you build anything, because Anthropic limits the number of buckets and workspaces. On AWS, several connected buckets can live in one account, provided each has a separate CloudFormation stack or a separate Terraform folder.

**Should readable data go in a second bucket?** Plan on one bucket for both kinds of data. A workspace can have two settings: **Sealed Safety Data storage**, and **Safety Case and Transcript storage**, which receives the Safety Cases and the Transcripts (readable copies of prompts and responses) that your team reads. When a workspace uses both, select the same bucket under each. A different bucket might not receive Transcripts and Safety Cases, even when the save succeeds.